**A colleague mentioned "client-side direct execution" for letting Claude script against our functions. What is that, and what's the catch?**

It's a do-it-yourself form of programmatic tool calling, the pattern in which Claude writes code that calls your tools. You hand Claude a code execution tool and describe the functions that exist in that environment. When Claude calls the tool with code, your application executes that code locally, where those functions are defined.

The appeal is that your application needs minimal re-architecting and you fully control the environment and the instructions. The catch is security: you are running untrusted code with no sandbox around it, and tool calls can serve as vectors for code injection.